**First check for `user_profile_billing_not_authorized`: the request**

On a 403 `user_profile_billing_not_authorized` in linked billing (Claude Platform OAuth, beta), inspect your own request before anything else. It must name the user profile that the customer linked. It must also authenticate in one of two ways: as the operator service account of the app that the customer linked through, or with that connection's access token. The service account of another of your apps gets this error if the customer hasn't linked through that app. Correct the request, because a new connection doesn't help with this cause.